Wind-load simulations in a bridge-design tool are slow. The Go developer who connected them to Claude doesn't want the conversation to sit waiting on one call; he wants to answer Claude at once that the job has started. His other tools already run through the Go SDK's automatic loop, and he looks for a way to do it there.

What he describes is an async tool: a slow tool call that is answered right away with `status: "running"`. The tool runner, the beta SDK helper that executes tools and returns their results to Claude automatically, does not support async tools.

An agent that uses them needs a hand-written loop on the Messages API. His code calls the API, detects the tool use requests, runs the functions and sends the results itself. The runner remains the default for custom-tool agents without this need.